**Can someone show me a complete usage response for Claude Desktop?**

*I'm new to this. Our LLM gateway now gets `GET /api/oauth/usage` calls from Claude Desktop, and I have no idea what to send back.*

Reply with HTTP `200` and a JSON body describing the limits of the user who made the request. This example covers a 5-hour limit (`session`), a weekly limit (`weekly_all`), and a monthly spend limit (`spend`):

```json
{
  "limits": [
    {"kind": "session", "percent": 42, "resets_at": "2027-01-05T15:00:00Z"},
    {"kind": "weekly_all", "percent": 18, "resets_at": "2027-01-11T00:00:00Z"},
    {
      "kind": "spend",
      "group": "monthly",
      "percent": 54,
      "resets_at": "2027-02-01T00:00:00Z",
      "is_active": true
    }
  ],
  "extra_usage": {
    "is_enabled": true,
    "monthly_limit": 50000,
    "used_credits": 27140,
    "utilization": 54,
    "currency": "USD"
  }
}
```

The money amounts are multiplied by 100, so this user has spent $271.40 of $500.00. Kinds your gateway doesn't enforce are left out.